**Q: The third-party tool we use to configure Claude workspaces takes API keys and nothing else. What has to be true before it can change human review on a workspace?**

Two things must hold together. First, an admin has to turn on **Allow API keys to perform sensitive actions** in the Claude Console, since no API key can perform sensitive actions by default. Second, the key must be a personal key or service account key scoped to the organization. The same conditions cover setting a workspace's External Storage.

Both changes are Admin API requests to `POST /v1/organizations/workspaces` or `POST /v1/organizations/workspaces/{workspace_id}` with `inference_data_privacy`. A Console Admin API key fails here whatever the setting says. The standard credential is a short-lived access token with the `org:admin` scope, so prefer it where possible: under the exception, whoever finds a leaked key can perform sensitive actions too.